`parent_organization_centralized_management_enrolled` is an activity type returned by the Claude Compliance API endpoint `GET /v1/compliance/activities`. Its schema object, `ParentOrganizationCentralizedManagementEnrolled`, records that a parent organization was enrolled in centralized management. The activity includes an `actor`, such as an `APIActor` or `UserActor`, and a `parent_organization_id` string that names the parent organization that was enrolled. Neither of those two fields is optional, unlike `id`, `created_at` and `members`.